A shopping assistant prints the first item of each Claude response and treats it as the answer. Its developer now wants two panels, one for the reasoning and one for the recommendation.

With thinking on in the Messages API, the first block isn't always the answer, so the code should check each block's type. This Python SDK example asks Claude Opus 5.6 for summarized thinking, a readable digest of its reasoning:

```python
client = anthropic.Anthropic()

response = client.messages.create(
    model="claude-opus-5-6",
    max_tokens=16000,
    thinking={"type": "adaptive", "display": "summarized"},
    messages=[{"role": "user", "content": "Coupon or discount first?"}],
)

for block in response.content:
    match block.type:
        case "thinking":
            print(f"Thinking: {block.thinking}\n")
        case "text":
            print(f"Answer: {block.text}")
```

A `"thinking"` block carries its summary in `block.thinking`, which feeds the reasoning panel. A `"text"` block carries the answer in `block.text`, which feeds the recommendation panel.